**Q: Our admin registered a GitHub Enterprise Server marketplace through `extraKnownMarketplaces`. I assumed Claude Code would ask for my login when it fetched the repository, but no prompt came up and the marketplace isn't working. What happened?**

Claude Code doesn't prompt in this case. For a plugin marketplace registered through the `extraKnownMarketplaces` managed setting, it clones the repository using whatever git credentials each machine already has. When a machine has no credentials for the GitHub Enterprise Server (GHES) host, the clone fails without asking for any.

Run `/plugin` and open the **Errors** tab, which shows why the clone failed. If missing credentials are the cause, your machine needs git access to the GHES host. The admin's entry registers the marketplace, but the credentials come from your machine. GHES support is available on Team and Enterprise plans.